**Blocking a whole host from Claude Code's MCP servers**

Shutting out `staging.example.com` completely, whatever the scheme or port, takes the pattern `*://staging.example.com:*/*`. For `https` servers alone on all ports, `https://staging.example.com:*/*` is enough. A common mistake is `https://staging.example.com/*`, which reaches only port 443 and leaves a server at `https://staging.example.com:8443/api` unblocked. The reason is that `serverUrl` entries in Claude Code's `deniedMcpServers` list follow the same port rules as allowlist entries, where a fully written hostname without a port means the default port.